**Telling Claude's script apart from the calls it makes**

Two details separate Claude's code from the tool calls that code triggers when reading a Programmatic Tool Calling trace on the Claude API: the ID prefix and the caller. In the Claude Cookbook's November 24, 2025 run with `claude-sonnet-4-6`, a `toolu_` ID with caller "code execution environment" marked a request like `get_expenses` or `get_custom_budget` issued by the running script, displayed as a Tool Use block. An ID starting with `srvtoolu_` and caller "direct" marked the Python script Claude had written, displayed as a Server Tool Use block.